**Q: Claude Code on the web keeps git credentials out of its sandbox, so I'm guessing something in the middle adds the real token before a push reaches GitHub. Right?**

Right. As Anthropic described it on October 8, 2025, Claude Code on the web uses a custom proxy service that transparently handles all git interactions. Inside the sandbox, the git client authenticates to this service with a custom-built scoped credential. The proxy verifies that credential and the contents of the git interaction, for example by ensuring that it pushes only to the configured branch. The proxy then attaches the right authentication token before sending the request to GitHub.